Brand names and legal entity names often differ in S&P Global data. Together AI maps to "Together Computer, Inc.", Character.ai to "Character Technologies, Inc.", and Runway ML to "Runway AI, Inc." When a company known to exist yields an empty result, the recovery order is to check `get_info_from_identifiers`, and, should that fail, retry with the alias from `references/sector-seeds.md` or with the `company_id` itself. This entity resolution guidance appears in funding-digest, the deal flow slide skill in the partner-built S&P Global plugin in anthropics/financial-services.